**Getting charts in Slack**

Charts can come from Claude in Slack in two ways. If the data is only Slack history, nothing has to be linked to the channel. If the data lives in a warehouse, an admin needs to have connected BigQuery, Snowflake or Redshift so that Claude can run the queries and send back charts. Both routes belong to the Claude Tag use case named "Answer data questions", which is aimed at analysts and teams that work close to data.